The canva-creator skill in Anthropic's Small Business plugin tells Claude not to auto-select a brand template for Canva Pro and Teams users. Claude instead lists the candidate templates it found in the owner's Canva library and asks which one to use. In the skill's example, each candidate carries its last-edited date:

```
I found 3 templates in your Canva library that could work for feed posts:
1. Square Post - Blue  (last edited March 2026)
2. Summer Promo - Green  (last edited April 2026)
3. Product Feature Card  (last edited Jan 2026)

Which one should I use?
```